Before adding anything new to the team's assistant, an IT administrator at a regional bike-rental company keeps an inventory of exactly which named actions each add-on brings. Her developers have asked for the Cloudflare connector for Claude, so she needs its full list.

The Cloudflare connector provides eight tools, a tool being a named function that the connector makes available in Claude:

```
docs
search
execute
whoami
submit_feedback
workers_diagram
d1_studio
d1_raw
```

For her notes, she can set these beside what the Claude marketplace listing says the connector does. It lets a user search the Cloudflare API and docs, and then read, create, update or delete resources such as Workers, DNS, R2, D1, KV and Zero Trust. It also includes interactive apps that diagram a Worker and query D1 databases.